Hana, a graduate student, uploaded her unfinished thesis chapter to Claude and got detailed feedback on its argument. She would like her study group to read that feedback without receiving the draft, and she has started retyping Claude's comments into an email.

Sharing the chat handles this. When a Claude chat with an attached file is shared, the file is left out of the snapshot (the shared view of the conversation) and remains private. She clicks "Share" in the chat's upper right corner, then "Share" in the pop-out. What anyone with the link does see is the conversation and Claude's responses, so any passage of the chapter that appears in a message is readable there. On Team and Enterprise plans, chats can't be shared publicly, and by default sharing reaches only members of the same organization.